# Decision guide: Console settings or Support for a Claude Console deletion?

Deleting a Claude Console account means deleting its Console organization, and every member of that organization is affected. Depending on your situation, the work happens in Console settings or goes through Anthropic's Support team.

| Your situation | What to do |
|---|---|
| You are a Console Admin and want the organization deleted | Delete it yourself from Console settings |
| The organization holds data that you still need | Back it up before deleting |
| A message about contacting the Support team appears when you try to delete | Contact Support to delete the account |
| You deleted the organization by accident within the last seven days | Contact Support to restore the account data |
| The deletion is more than seven days old | It can no longer be reversed |

Support is the right route in two of these cases, for different reasons. In the first, the organization still exists but cannot be deleted through the self-service pathway, which is the flow that an Admin completes in Console settings. This applies in some scenarios only, and you learn of it from the message shown during your attempt.

In the second case, the organization has already been deleted and you want it back. Support can restore account data, but only within seven days of deletion. That limit is the reason to back up any necessary data beforehand, since a need that surfaces after the seventh day can't be met by reversing the deletion.